Findings have been showing up for a week at a used-book reseller, yet the pricing agent at the top of the list keeps running. The developer had assumed that enabling reviews on self-hosted Claude Managed Agents would also stop agents on its own.

Turning on risk detection starts the checks, while automatic pause is a separate setting called **Auto-pause** that has to be switched on by itself. In the server's console, open the **Risk detection** page, click **More actions**, turn on **Auto-pause**, and confirm.

The confirmation deserves some thought. A pause stops every running session of the agent, blocks new sessions, and ends the sandboxes of all its sessions. An administrator can later click **Resume** on the agent's page, but the ended sandboxes do not return, and the next check can pause the agent again.